A sales coordinator runs setup in Cowork, Anthropic's agentic desktop application, and waits for a browser tab with his task board to pop up. None appears, and he suspects that something broke. This is the intended behavior of the `start` skill in Anthropic's productivity plugin.

The skill tells Claude not to use the shell commands `open` or `xdg-open` for the dashboard. Its reason is that in Cowork the agent runs in a VM (virtual machine), so shell open commands won't reach the user's browser. Claude instead gives the user this message:

```
Dashboard is ready at `dashboard.html`. Open it from your file browser to get started.
```

The coordinator's next move is to find `dashboard.html`, the plugin's local visual dashboard file, in the working directory with his file browser and open it from there himself.